Relative paths are the references between files in an `ant apply` project (`ant` CLI 1.30.0 or later). Where the Claude API expects the ID of another resource, you write the path to the file that defines it. The command creates the resources in dependency order and substitutes the real IDs. In `agents/reviewer.md`, a skill is attached like this:

```yaml
skills:
  - ../skills/pr-summary
```